A tooling engineer needs to know when her unattended agent has stopped making progress. A hard cap on turns is her first idea. Michael Carpenter of Twilio surveyed other autonomous coding systems while building the Feature Factory with Claude Code, and he said he found that nobody relied on fixed turn limits. That finding led him to add stall detection, which watches the pattern of activity and recognizes three conditions. The same tool called three times with the same input counts as a stall. Alternating patterns count as oscillation. No file changes counts as idle. Stall detection was one of the steps Carpenter described on the way from human approval after every phase to headless runs with no human in the loop. The engineer can apply the same three checks to her agent's tool calls and file changes.